Priya, an IT administrator at an architecture firm, wants to hand every Claude Code user the firm's records server. She tested it by pasting the configuration into her own user settings file, and nothing loaded.

The key she used, `managedMcpServers`, provides remote MCP servers to all users, and Claude Code honors it only in a managed settings source. She has four places to choose from:

- server-managed settings
- a Claude apps gateway policy
- an MDM profile or registry policy
- `managed-settings.json`

Claude Code ignores the key in user, project and local settings files and in the per-user Windows registry (HKCU), which explains her failed test. She moves the block into the firm's MDM profile. If an organization has more than one admin source, Claude Code by default takes servers from just one, chosen by rank, unless the sources are merged. Clients need v2.1.259 or later.